`capabilities.server_tools` is the entry in the Anthropic Terraform provider's `anthropic_models` data source that reports whether a model supports the web search and code execution server tools. Its `supported` field is true when the model supports at least one of the tools. Model support is no guarantee of access: a supported tool can still be rejected for your organization, for example when an admin has turned web search off.

```hcl
data "anthropic_models" "example" {}

output "server_tool_models" {
  value = [for m in data.anthropic_models.example.items : m.id if m.capabilities.server_tools.supported]
}
```